**`id`, `name` and `description` of a listed service account**

`id`, `name` and `description` are three read-only String attributes on each entry of `items` in the `anthropic_service_accounts` data source, part of the Anthropic Terraform provider. The `id` attribute holds the tagged ID of the service account. The `name` attribute is a slug identifier chosen by an admin. The `description` attribute is optional free text, so a service account does not have to have one.